If a helper in your Java code holds its base URL in an `Optional<String>`, it has to resolve that to a plain string before building a request with the Claude API Java SDK release for API version `2026-10-21`. The builder form that took an `Optional<String>` has been removed. Falling back to `null` for an empty `Optional` does not work either, since the remaining method, `baseUrl(String)` on the `HttpRequest` builder, no longer accepts it.

```java
String url = "https://api.anthropic.com";
HttpRequest request = HttpRequest.builder().method(HttpMethod.GET).baseUrl(url).build();
```